**PDF support and coordinates on the Claude API**

PDF support lets Claude take PDF documents as input, and it does so by rasterizing each page, that is, converting it to an image, on the server. The developer has no control over the dimensions of those page images. As a result, coordinates Claude returns for PDF content cannot be reliably mapped back onto the page. Work that depends on coordinates should rasterize the pages locally and pre-resize the images to the size Claude processes before uploading them.